**No call cap or output cap for an advisor in Claude Managed Agents**

A developer who looks for `max_uses` or `max_tokens` while giving a Claude Managed Agents agent a stronger model to consult will not find them, since that product has neither option for its advisor. The place of configuration is different too. The Messages API takes a tool of type `advisor_20260301` in `tools` (the advisor tool, in beta), whereas Managed Agents reads the `advisor` setting from the agent's `multiagent` block.